Retained thinking from earlier turns, on a model such as Claude Opus 5.5 or Claude Sonnet 4.6 that keeps it by default, is billed as input on the Claude API and occupies the context window. It does not count toward `max_tokens`. Keeping these thinking blocks allows prompt cache hits across the conversation and has no negative effect on model performance.